A university's systems engineer knows that the campus has roughly 800 Claude groups, yet her nightly export stops at exactly 500 rows. She suspects a bug in her code.

The round number comes from a default. On the Claude API's List Compliance Groups endpoint (`GET /v1/compliance/groups`), the optional `limit` query parameter caps how many results one response holds. Left out, it is 500. It accepts values from 1 up to 1000, so she can raise it:

```bash
curl "https://api.anthropic.com/v1/compliance/groups?limit=1000" \
    -H 'anthropic-version: 2026-10-21' \
    -H "Authorization: Bearer $ANTHROPIC_COMPLIANCE_API_KEY"
```

Since 1000 is the ceiling, a larger campus cannot be fetched by raising `limit` further. Her export should also check `has_more` and, when it is `true`, send the `next_page` token back as the `page` parameter.